A team choosing where to view OpenTelemetry traces from the Claude API and the Anthropic SDK might want a platform that is open and fully managed, which is how the partner Grafana Cloud is described. Another team might want production-grade observability for AI and for general use, which is the description of the partner Pydantic Logfire. The requirement for any destination, these two included, is accepting OTLP (OpenTelemetry Protocol).